**Ordering question: one-turn reminder before or after the tool results? My plan is to add it on each loop iteration.**

After. A turn-scoped reminder, meaning a system message with `clear_at: "next_user_message"` sent with the beta header `mid-conversation-system-clear-at-2026-08-21`, follows the user message that carries the `tool_result` blocks:

```json
[
  {
    "role": "user",
    "content": [
      { "type": "tool_result", "tool_use_id": "toolu_01", "content": "2 failed, 48 passed" }
    ]
  },
  {
    "role": "system",
    "clear_at": "next_user_message",
    "content": "Run the linter before you report that a task is done."
  }
]
```

Rethink the every-iteration part if you use Claude Sonnet 5.5. That model can ignore your own instructions and reminders as a prompt injection when they come after every tool result, even though you are the operator. On Claude Sonnet 5.5, don't send a reminder after each result.